A university department keeps outside sharing switched off for its whole Claude organization. Still, the newly appointed administrator hears that a conference schedule made in Claude was passed by link to visiting speakers. She wants to know who made the exception and whether it still stands.

The Compliance API activity feed, `GET /v1/compliance/activities`, logs this as `claude_artifact_external_sharing_permission_updated`. The activity records that an organization admin allowed one artifact to be shared outside the organization by link while the organization-wide external sharing setting was off, or that the admin revoked that permission.

```
GET /v1/compliance/activities?activity_types[]=claude_artifact_external_sharing_permission_updated
```

Each record carries `claude_artifact_id`, the tagged ID of the artifact, and an `action` of `allowed`, `revoked` or `unspecified`. She picks out the records for the schedule's ID, reads `actor` to see who acted, and orders them by `created_at` to find the latest action.